**Prompt review: asking for a draft that is easy to check**

With Claude for Nonprofits in Claude Cowork, Claude can carry a draft up to the point of sending, and the user reviews it before it goes out. Here is a sample prompt for the `/grant-reporting` skill, which drafts a report to a funder:

> We owe [funder] a report on our grant. Can you draft it using their form, show the source of every figure, and leave a placeholder where a number is missing? I'll write the reason for any line where we spent more than we planned.

Read it against the three questions to ask before sending any draft.

**Is each claim sourced?** Every figure and claim should have a source that you can check. The phrase "show the source of every figure" requests this for the report's numbers.

**Is each gap marked?** A missing figure, name, or date should appear as a placeholder in brackets. The prompt asks for one "where a number is missing", and during review you look for the same marker on absent names and dates.

**Is any fact stated that you didn't provide?** If you find one, ask Claude for its source. The prompt's final sentence keeps the reasons for overspending in your hands.

Checking applies to other skills too. A proposal from `/grant-proposal-writing` needs each figure matched to the source Claude cites, since Claude can make mistakes.

After the three questions comes a decision: use the draft, revise it, or start over. A board update, a job posting, or any other draft can be reviewed the same way.